**Q: I assumed Claude does the arithmetic itself in Kepler Finance, for a ratio, say. Is that how it works?**

That isn't the design. Kepler built deterministic execution environments that Claude can invoke for every operation that must be provably correct, such as computing a ratio or resolving a fiscal period. The team also developed a proprietary ontology, which maps financial concepts to precise definitions and formulas and is customizable on a per-use basis. Security and access control restrictions are enforced at every step, governing which data sources each user can pull from. Anthropic described this architecture in its April 30, 2026 profile of Kepler, where Claude's role is the reasoning and interpretation layer.